**Worked example: filling the profile in the Common Room contact-research skill**

Suppose a rep asks Claude, equipped with the contact-research skill from the partner-built Common Room plugin, to research a contact by email address. In this hypothetical case Common Room returns a title, company, email, LinkedIn URL and GitHub profile, along with scores, several activities, website visit data and Spark data. Spark is Common Room's research on a person's background, influence and persona. The newest activity is 40 days old. The skill's template calls for the following treatment.

**Overview.** Two sentences say who the person is, what their role is and what the relationship status is.

**Details.** Title, company, email and LinkedIn URL are listed. GitHub goes under other profiles, which can also hold Twitter/X and, if available, a CRM link.

**Scores.** Every score is given as a raw value or a percentile.

**Recent Activity.** The window is the last 60 days, written as 3–5 bullets with dates, and the skill tells Claude to lead with this activity. Because 40 days exceeds the 30-day threshold for the newest item, the skill calls for a flag.

**Website Visits.** A total visit count and a list of the pages visited cover the last 12 weeks.

**Spark Profile.** The Spark data is non-null, so persona type, background summary and influence signals appear. Null Spark data would have removed this part.

**Account Context.** One or two sentences describe the status of the contact's company.

**Conversation Starters.** The profile ends with 2–3 specific openers, each backed by a signal.